**Q: First project with Claude Managed Agents here. I have a session ID. How do I send events to the session and see the events on it?**

The Claude Managed Agents beta Sessions API has three endpoints for session events, named List Events, Send Events and Stream Events:

```
GET  /v1/sessions/{session_id}/events
POST /v1/sessions/{session_id}/events
GET  /v1/sessions/{session_id}/events/stream
```

Listing and sending share one path and differ only in HTTP method: `GET` lists the session's events and `POST` sends events. Streaming is also a `GET`, with `/stream` added after `/events`. In each path, replace `{session_id}` with the ID of your session.